**A dial to turn before reaching for another model**

A museum's audio-guide writer, built on Claude, produces good scripts, yet the curators complain about wait times and finance complains about cost. The developer's first instinct is to rebuild everything on a smaller model.

Several Claude models support the effort parameter, which trades intelligence for speed and cost. Adjusting effort often works better than changing models, so it is worth trying first, provided the current model supports it.

The method has two parts. Begin at the recommended effort level for the model in use, then move the level according to eval results. For the audio guide, the developer tries a lower level and checks whether scripts still pass the museum's test set. For a task that needs more intelligence, the adjustment goes the other way; `xhigh` and `max` are among the levels.